Code that branches on advisor failures in the Messages API has six specific cases and one general case to handle. For the beta advisor tool, where an executor model consults an advisor model, the specific cases are a spent call cap (`max_uses_exceeded`), a rate limit (`too_many_requests`), capacity limits (`overloaded`), an oversized transcript (`prompt_too_long`), a timeout (`execution_time_exceeded`) and a configured advisor model that is not available (`model_not_found`). Every remaining failure is reported under the seventh `error_code` value, `unavailable`.